A seed catalog's pricing agent is marking down the wrong varieties through an MCP server, and the on-call developer needs to cut it off and know when its access really ends.

The agent runs on self-hosted Claude Managed Agents and identifies itself with agent tokens, short-lived JSON Web Tokens signed by the server. There is no single long-lived token: the server signs a new one for each tool listing or tool call. Two actions stop the agent's tokens. The developer can remove the MCP server entry from the agent, or archive the agent.

Neither action cancels a token that has already gone out. That token stays valid until its `exp` claim, which is at most 5 minutes away by default. With default settings, the developer should count on that window before calling the access closed.